Keyboard access to live artifacts came to Cowork in Claude Desktop v18.19841.1 (2026-12-01). A user could Tab to the artifact, press Enter to go in, and press F6 or Esc to come back. In third-party deployments, which run Claude Desktop with a third-party provider, the same access extended to designs and slide decks.